The Policy Redraft Memo is the output of the policy-redraft skill in Anthropic's claude-for-legal regulatory-legal plugin. It opens with a work-product header and a reviewer note, then names the gap, regulation and policy with the status "PROPOSAL — not yet reviewed or approved". A three-sentence Bottom line states the gap, what the redraft does and what needs review. The marked-up sections follow, then a change summary table with the columns #, Provision, Current, Proposed, Why and Verify. A before-applying checklist and a list of next-step options end the memo.